An external `<img src>` shows up broken in an MCP app widget, the interactive UI a host mounts in an iframe inside the chat. Anthropic's `build-mcp-app` skill (in the `mcp-server-dev` plugin) gives two causes: the Content-Security-Policy's `img-src` rule and referrer hotlink blocking. The recommended fix is to fetch the image on the server and inline it as a `data:` URL in the tool result payload.